# Reference: omit, set or null in a Claude Tag settings update

An update through the Claude Tag API (beta, Claude Enterprise organizations only) treats each setting of a Slack channel or workspace in one of three ways, depending on what the `settings` object holds.

| What you send | Effect |
|---|---|
| Nothing for that setting | The setting keeps its value. |
| A value | The channel or workspace stores the value. |
| `null` (`None` in Python) | The stored value is cleared, and the setting is inherited again. |

The first Python SDK call below sets a value, turning Claude off in a channel (the field is `Enabled` in C# and Go). The second clears that channel's instructions. Each leaves all other settings untouched.

```python
import anthropic

client = anthropic.Anthropic()

client.beta.organization.claude_tag.slack_channels.update(
    "slch_011CZkZmRt4vNq8sHbYw2KdX",
    settings={"enabled": False},
)

channel = client.beta.organization.claude_tag.slack_channels.update(
    "slch_011CZkZmRt4vNq8sHbYw2KdX",
    settings={"instructions": None},
)
```

After the second call, the response has no instructions, and the inherited ones alone apply.

**Side effects of clearing.** Removing a stored `false` can turn Claude on. Removing a guest policy of `restrict` can let Claude answer while a Slack guest is in the channel.

**Values that can't be cleared.** A request gets a `400` if it clears either of these stored values:

- the reply mode, which sets how Claude takes part in a channel
- an environment that is a restricted runner pool, which only some members may use and which an organization owner chooses in claude.ai

**No partial writes.** When the API rejects one setting in a request, it stores none of the settings that were sent with it.